**Q: Has anyone at Anthropic written a beginner's guide to Claude Cowork? I'd like to hear from someone who uses it for ordinary office work.**

A: Yes. Austin Lau, growth marketing lead at Anthropic, wrote "Best practices for getting started with Claude Cowork", an article dated June 3, 2026. It covers three things: when to use Claude Cowork, how to decide which workflows to delegate to it, and concrete steps for getting started. Claude Cowork is the workspace in the Claude desktop app where you hand Claude a task and get finished work back. Lau's examples come from his own marketing job, and he asks readers to look for the pattern in them rather than for a workflow to copy.